`variants[].metrics` in the hillclimb state schema (v2) stores metric values on a variant as a whole, and the eval report uses it only as a fallback. It applies to metrics that never appear in any example's `scores`, such as a `train_score` pulled from `summary.json`. Once a metric shows up per row, the report ignores whatever value the variant lists for it under `metrics`.